The ChEMBL Connector for Claude provides six tools as part of giving Claude access to the ChEMBL Database, a manually curated resource of bioactive drug-like compounds. Its Claude marketplace listing names them in this order:

```
get_admet
get_bioactivity
compound_search
drug_search
get_mechanism
target_search
```

Three of the names begin with `get_`, and the other three end in `_search`.